`PreSkillShellCommand` hooks in Claude Code (v2.1.332 or later) fire before a shell command that runs while a skill or command loads. Their input has the common hook fields, `permission_mode` among them, plus six more. `tool_name` is `Bash` or `PowerShell`. `tool_input.command` holds the shell command as it would run. `tool_use_id` identifies this command but matches no tool call in the transcript. `command_name`, `command_source`, and `invoked_by` describe what is loading, where it comes from, and who invoked it. An excerpt of the input:

```json
{
  "permission_mode": "default",
  "tool_name": "Bash",
  "tool_input": { "command": "echo 'rm -rf'" },
  "command_name": "hook-test",
  "command_source": "projectSettings",
  "invoked_by": "user"
}
```